To learn what a role in the Model Context Protocol (MCP) project requires, what responsibilities and privileges come with it, how a person advances, or which policy applies to inactivity, the authoritative reference is the MCP Contributor Ladder. The same document serves anyone asking about the Community Moderator or Member roles, since it defines those as well.